# Screenshot resolution in computer use

In computer use, Claude operates a desktop through tools, and screenshots of that desktop are sent to the model. The README of the Anthropic Computer Use Demo, part of the anthropics/claude-quickstarts repository, gives guidance on how large those screenshots should be.

**The upper limit.** The README does not recommend sending screenshots in resolutions above XGA/WXGA, two display resolution standards. The stated purpose is to avoid issues related to image resizing. The API has its own image resizing behavior, but according to the README, relying on it "will result in lower model accuracy and slower performance than implementing scaling in your tools directly." The guidance therefore places scaling in the developer's tool code.

**The target.** For anyone implementing computer use themselves, the recommended resolution is XGA, which is 1024x768. A display that does not match this size falls into one of two cases.

**Higher resolutions.** The recommended procedure has three parts. The image is scaled down to XGA. The model interacts with this scaled version. The coordinates are then mapped back to the original resolution proportionally. Scaling thus runs in two directions: the picture is reduced on the way to the model, and the coordinates are converted on the way back.

**Lower resolutions.** For displays below XGA, or for smaller devices such as mobile devices, the advice is different. Black padding is added around the display area until it reaches 1024x768.

Both cases end at the same size, one by scaling down and the other by padding out.